**What happens above 800 characters or three lines**

Two thresholds govern pasting into the Claude Code prompt: more than 800 characters, or more than three lines. Crossing either one makes Claude Code collapse the input so that the input box remains workable, although the entire pasted content still goes out when you submit the prompt. In the input box, the collapsed text is represented by a short placeholder, for example `[Pasted text #1 +120 lines]`.